Creating a discovery, previewing, and confirming a paid preview each have a dedicated tool for both similar-company searches and decision-maker searches in Claude. For similar companies, the tools are `enrichley_create_company_lookalike_discovery`, `enrichley_preview_company_lookalike` and `enrichley_confirm_paid_company_lookalike_preview`. For decision-makers, they are `enrichley_create_people_search_discovery`, `enrichley_preview_people_search` and `enrichley_confirm_paid_people_search_preview`. These tools belong to the Company Lookalike and People Search features of the Enrichley plugin, listed on the Claude marketplace.